**Budgeting a long-running agent on Claude Sonnet 5.6. Which of the earlier thinking blocks in my request count toward the bill?**

The ones the model can use. Claude Sonnet 5.6 has preserved thinking, the feature that determines which thinking blocks from earlier turns are usable. On such a model, usable blocks remain in context and the Claude API bills them as input, so include that earlier reasoning in your input estimate.

Two kinds of block aren't billed. One is a block written by a model whose thinking the current model can't read. The other is an account-bound block sent from an account that is neither the producing one nor linked to it. The API drops both kinds from the request, and Claude answers without that reasoning.